Offering Claude a custom tool from Go, in a loop that you write yourself, takes a definition and a wrapper. You first fill in an `anthropic.ToolParam` with the tool's name, description and input schema. You then take its address and place it in a union value, since the request's `Tools` slice does not accept a bare `ToolParam`.

```go
addTool := anthropic.ToolParam{
    Name:        "add",
    Description: anthropic.String("Add two integers"),
    InputSchema: anthropic.ToolInputSchemaParam{
        Properties: map[string]any{
            "a": map[string]any{"type": "integer"},
            "b": map[string]any{"type": "integer"},
        },
    },
}
tools := []anthropic.ToolUnionParam{{OfTool: &addTool}}
```

The wrapper is `anthropic.ToolUnionParam`, and `tools` becomes the `Tools` value of `anthropic.MessageNewParams`.